**Q: I'm following the Claude Academy course on Claude with Google Cloud's Vertex AI, and the reminder example has several tools. Wouldn't a single "set reminder" function be enough?**

The reminder example uses three tools, each written as a tool function, which is a plain Python function that Claude can call. Each one fills a different gap:

1. **Get the current date and time.** Claude needs to know the current date and time.
2. **Add a duration to a date.** The course notes that Claude isn't perfect at date-time addition, so a function does the arithmetic.
3. **Set a reminder.** The application needs a way to create the reminder itself.

A lone reminder function would handle only the third need. It would leave Claude without the current time and without help on the date arithmetic.